Params classes and result classes follow different naming rules on the beta Message Batches path of the Claude Java SDK, `client.beta().messages().batches()`, which handles asynchronous batches of Messages API requests that need a beta feature.

| Kind | Rule on the beta path | Classes |
|---|---|---|
| Params | Same name, package `com.anthropic.models.beta.messages.batches` | `BatchCreateParams`, `BatchResultsParams` |
| Results | `Beta` prefix added | `BetaMessageBatch`, `BetaMessageBatchIndividualResponse` |

For params, only the import tells the beta class from the non-beta one.